Recording an edit to a Word document as a tracked change, rather than silently altering the text, takes a wrapper around the runs involved. Inserted runs go inside `<w:ins>` and removed runs inside `<w:del>`, each carrying `w:id`, `w:author` and `w:date` attributes. Removed text also changes its element name: it is held in `<w:delText>` instead of `<w:t>`. These are the rules that the docx skill in Anthropic's anthropics/skills repository gives Claude for redlining in the XML.